**Timeline: how Claude use grew at Jamf**

Jamf manages and secures Apple devices for more than 70,000 customers. It procured Claude Enterprise, an interface any employee could use from the first day, through AWS Marketplace. Anthropic's case study gives the markers below, some as elapsed time and some as calendar references, so the calendar entry cannot be placed exactly against the others.

**Within four weeks.** Jamf had assigned its first 1,000 Claude Enterprise licenses. Demand outpaced supply, and more than 200 employees joined a waitlist that built up in days.

**Within eight weeks of company-wide launch.** Active usage among licensed employees reached 89%.

**Since early 2026.** Claude Cowork has been switched on across all of Jamf's Claude Enterprise licenses. With it, employees who have no technical background can build interactive, reusable tools and do not need engineers to take part.

**When the case study was written.** Three developments were current:

- The license count was being raised to 2,000.
- The 2026 goal of 60% active usage across the organization had already been exceeded.
- For more deeply embedded use cases, API-based implementations were underway through Claude on Amazon Bedrock. Amazon Bedrock is a platform for building generative AI applications and agents at production scale, and Jamf uses it as the API layer for embedded automation.

The employee rollout and the API work are linked by Jamf's use case library. Its 285 entries, documented across all 16 departments, were serving as a pipeline for identifying which workflows deserve deeper integration.